**How long do I have to repair our app's setup after `unauthorized_client` before I need to bother the customer again?**

Until the authorization code expires. In Claude Platform's linked billing (beta) the code lasts 5 minutes, and an `unauthorized_client` refusal doesn't consume it, so fix the setup in the Claude Console and exchange that same code.

The window can be tight, because a saved change can take a few minutes to reach `auth.claude.com`. If the exchange is refused again, wait and retry. Should the code expire first, the customer has to approve again. When the cause is neither the app's setup nor a service account that no longer exists, contact Anthropic support, or your Anthropic account team if you have one.